A TypeScript, Java, Go, Ruby, C# or PHP tool that fails under Claude's beta tool runner (the SDK's automated tool loop) leaves no failure log unless you write one. Put a catch inside the tool function, record the exception there, and only then return or rethrow it. Python developers can skip that step for unhandled exceptions: their SDK already records the whole exception and its stack trace through the standard `logging` module.